**What does a policy-lookup answer look like on the page?**

The policy-lookup skill in Anthropic's human-resources plugin supplies a markdown template with a title and five parts:

```markdown
## Policy: [Topic]

### Quick Answer
### Details
### Exceptions / Special Cases
### Who to Contact
### Source
```

Quick Answer is a direct reply of 1-2 sentences. Details gives the relevant policy points in plain language, and Exceptions / Special Cases holds any exceptions or edge cases. Who to Contact names the person or team for questions beyond what is documented. Source says where the information came from, by document name, page or section.